A facilities coordinator for a manufacturer with several plants is adding a new building and wants the phone system's emergency location records to include it. She also wants to see which employees are still on a default emergency address. The plants are Zoom sub accounts.

The permission her developer needs is Zoom's classic OAuth scope `phone:master`, which views and manages all sub accounts' Zoom Phone information. The Zoom plugin in Anthropic's knowledge-work-plugins repository lists its emergency and location APIs in `classic-scopes.md`. Add an emergency service location records the building, while List emergency service locations and Get emergency service location details confirm what is stored. List default emergency address users answers her second question. Three further location calls fall under the same scope: List real time location for users, List detectable personal location users and List users permission for location sharing.